Halfway through a call about a billing dispute, a new agent needs the right policy document while the customer waits. At SK Telecom (SKT), the tool for that moment is In-Call Assist, one of two Claude-powered solutions that SKT deployed using Claude in Amazon Bedrock. According to Anthropic's case study, In-Call Assist provides agents with real-time document search and answers, and it delivers relevant information automatically. Its aim is to reduce the cognitive burden on overwhelmed agents, so the person on the line has the material brought to them during the conversation. The second solution, Post-Call Processing, handles routine work after the call ends. For in-call assistance, the case study reports that human agents' quality rating of the model's responses increased by 34%.